Claude Cowork can prepare a user for a meeting by combining scattered context into one document, as Anthropic's Claude Cowork product guide shows. In its example, a partnerships lead asks for a one-page prep doc built from a recent Gmail thread, two Slack exchanges, a shared Google Doc and calendar notes from the previous meeting. The result threads together the relevant context from each place and links back to the originals. The guide says Claude Cowork will tell the user if any source was inaccessible, for example if Gmail isn't connected yet.